**Cache diagnostics keeps giving me `previous_message_not_found`. I sent the beta header on turn one and pointed `previous_message_id` at it on turn two, so it should be there, right?**

The header isn't enough. Since September 9, 2026, the Claude API stores a request's fingerprint for cache diagnostics only when that request includes the `diagnostics` object. A request carrying just the `cache-diagnosis-2026-04-07` header is accepted, but no fingerprint is saved. When your second turn refers to it through `previous_message_id`, there is nothing to find, and you get `previous_message_not_found`.

Put `diagnostics` on every turn of the conversation, including the first. The opening request has no earlier message to point to, so give it a null value:

```json
{
  "diagnostics": {"previous_message_id": null}
}
```

Later turns then point `previous_message_id` at a request whose fingerprint was stored.